Nadia is on call for a small online shop. She wants each new production error to start getting fixed without her, and she also wants a way to start a fix by hand for an error she chooses.

The Sentry autofix quickstart, in `managed-agents/sentry-autofix` of the GitHub repository anthropics/claude-quickstarts, covers both. It is a long-running Node server built on Hono. Sentry posts a signed `issue` / `created` webhook to `/webhooks/sentry`. `src/app.ts` verifies the signature with an HMAC check, accepts only `issue.created`, and hands the issue to `src/fixer.ts`, which starts one Claude Managed Agents session per issue.

For a manual run, Nadia passes the issue's short ID, and the same path runs without a webhook:

```bash
npm run fix -- SHOP-1A
```